**Q: Just checking: with the clinical-trial-protocol skill, dates of birth stay out of the study database and we record age only?**

Correct. The data-protection provisions in Anthropic's clinical-trial-protocol skill keep names, addresses, dates of birth and medical record numbers out of the study database, with age recorded in place of birth date. Each participant gets a unique subject identification number, such as "001-001". Electronic data are stored on password-protected, encrypted servers, and physical records go in locked filing cabinets. The site master log, which links subject IDs to identifiable information, is kept separately in a locked location. Data go to the sponsor by secure encrypted transmission, and routine transmissions contain no Protected Health Information (PHI).